**Q: The MCP OAuth sample has `auth.example.com` in two constants. What goes there?**

Both placeholders in the Model Context Protocol (MCP) authorization example servers (protocol version 2026-07-28) describe your authorization server, the service that logs users in and issues access tokens. In TypeScript they look like this:

```typescript
const ISSUER = "https://auth.example.com";
const METADATA_URL =
  "https://auth.example.com/.well-known/oauth-authorization-server";
```

Point `METADATA_URL` at the address where the authorization server publishes its metadata. Then open that document, find its `issuer` field, and copy the value into `ISSUER` exactly as written. Python uses the same two names. The C# example names them differently: the issuer value goes in `issuer`, and the metadata address goes in `metadataUrl`. Change both before you run the server.